The Trustfull connector for Claude provides five tools:

- `get_product_fields_catalog`
- `get_reason_codes_catalog`
- `score_email`
- `score_ip`
- `score_phone`

Trustfull is a fraud intelligence platform, and the three tools whose names begin with `score_` match the identifiers it draws signals from: email addresses, IP addresses and phone numbers. The other two tools have names that begin with `get_` and end in `_catalog`.